Marisol manages a wedding venue. Last week she watched her colleague Dev ask Claude in their Slack events channel to find an open slot on his calendar, and it worked. Now Dev is out sick, and she wants to ask Claude the same thing about his schedule.

That request won't reach Dev's calendar. He was using a personal connector, a tool such as a calendar or email that a member adds to their own claude.ai account. Claude Tag (Claude in Slack) can use it for that member's requests in a channel, but other people in the channel can't use it. Marisol can add connectors to her own claude.ai account. Claude asks her before using them in a channel and reaches only what her account can reach. Personal connectors in channels are on for every organization on the Team plan, with nothing for an admin to set up.